**Q: I'm building a tutoring bot on the Claude API. Students mostly say "next" or "got it", then suddenly ask for a proof. Is there a feature for making Claude work harder just then?**

Per-message effort fits this pattern. Effort is the setting that governs how many tokens Claude spends on thinking, text and tool calls, and its per-message form lets the level differ from one user turn to another. The cached prefix of the conversation is kept when the level changes this way, so the proof request does not force a cold cache. Leave the routine turns at a lower level and raise effort only for the turns that need it.

The feature has restrictions and rules on when a change takes effect, so check those first. Settings that turn thinking off may not combine with it.